CLUE Investigate is the part of Anthropic's CLUE (Claude Looks Up Evidence) platform that lets security analysts query all security-critical logs in natural language. Claude executes the necessary SQL queries. Jackie Bow, technical lead of the team that built CLUE, says, "Claude is much better at writing precise queries than humans are." The tool runs an agentic loop in which an orchestrator issues commands to sub-agents. Those sub-agents execute queries in parallel, gather findings and synthesize the results into investigation summaries.